`build-zoom-rest-api-app`, the Zoom plugin's REST API reference skill in `anthropics/knowledge-work-plugins`, includes a quick reference for Zoom API errors. It attributes "401 Unauthorized" to an expired token or wrong scopes and routes the reader to `concepts/authentication-flows.md`. For "429 Too Many Requests", it says to check the response headers for the reset time and points to `concepts/rate-limiting-strategy.md`.